**Saving session files before sandboxes come back**

Sessions newer than the backup, along with sessions you have just archived, lose files when sandboxes start again on a restored self-hosted Claude Managed Agents deployment. The time to save those files lies between the database restore and the start of sandboxes. While the sandboxes are still held back, go through both kinds of session and make a copy of what each one has in `/workspace`.